After a failed update, a developer at a pet food subscription service expects a half-finished state. His request dropped an old inventory plugin from Claude's Slack setup and introduced a new one, and it came back `400` `cmek_not_ruled_out`. He starts writing code to put the old plugin back.

No repair is needed. His organization is approved for a customer-managed encryption key (CMEK), which makes it one with restricted changes. For such organizations, the Claude Tag API (beta, Claude Enterprise organizations only) refuses whole any request that both adds and removes, so the Claude Tag Bundle, the set of contents that holds the plugins, keeps the old plugin. For his kind of restriction, a request that only removes is allowed, so he could resend `plugin_ids` without either plugin. He might then be unable to add the old one back.